Tooltips in a spreadsheet product have grown into paragraphs. Each round of tuning the Claude API prompt that writes them picked a wordier winner, and the grading instruction behind those picks is a single line: "Which is better?"

The grader here is an LLM judge, a model that scores outputs, and its prompt needs two repairs. First, it should tell the judge not to reward length for its own sake. Without that instruction, judges reliably prefer longer answers, a tendency called verbosity bias. Second, the open question should give way to a concrete rubric of specific, checkable properties. For tooltips, the developer might write:

```
Does the tooltip name what the function returns?
Does it mention every required argument?
Do not reward length for its own sake.
```

Each question can be checked against the tooltip's text, which "which is better?" does not allow.